When an unwanted skill in Claude Code arrived as part of a plugin, the way to drop it is to turn off or uninstall the plugin that supplies it. The plugin's skills are unloaded once the change applies, or at the next restart. Both disabling and uninstalling are available from the `/plugin` menu, and the direct command for uninstalling is `/plugin uninstall <plugin-name>@<marketplace-name>`.